**Where can a custom HTTP client be plugged in?**

*Designing a wrapper around the Anthropic Python SDK. What are my injection points for HTTP settings like a proxy?*

There are two. The first is the constructor's `http_client` argument:

```python
from anthropic import Anthropic, DefaultHttpxClient

client = Anthropic(
    http_client=DefaultHttpxClient(proxy="http://my.test.proxy.example.com"),
)
```

The second is `with_options()`, which customizes the client on a per-request basis:

```python
client.with_options(http_client=DefaultHttpxClient(...))
```

Use the constructor when the settings belong to the client as a whole, and `with_options()` when only individual requests need them. In either place the value must be an `httpx2` client, since the SDK runs on that fork of `httpx`, and a client from the separate `httpx` package raises a `TypeError`. `DefaultHttpxClient` keeps the SDK's default timeouts and connection limits.